**Which endpoint do I hit to give Claude shell access? Is there a separate URL for it?**

There is no separate URL. You use the Messages API at `/v1/messages` and include the `bash` tool in the request. The bash tool is offered on every Claude model, and its current version is `bash_20250124`. With the Python SDK:

```python
client = anthropic.Anthropic()

response = client.messages.create(
    model="claude-opus-5-6",
    max_tokens=1024,
    tools=[{"type": "bash_20250124", "name": "bash"}],
    messages=[
        {"role": "user", "content": "List all Python files in the current directory."}
    ],
)
```

It is a client tool, so Claude does not execute anything. The response carries a `tool_use` block naming the command, and your application runs that command in a bash session it owns and sends the output back in a `tool_result` block.